Volunteers at a food bank coordinate shifts through a small Ruby app, and its maintainer wants weekly reminder texts written by Claude using the AWS account the app already has. The Anthropic Ruby SDK covers this with `Anthropic::BedrockMantleClient`, which talks to `bedrock-mantle`, the Amazon Bedrock endpoint that serves Claude through the Messages API with the same request body shape as the Claude API.

Setup takes two gems: `bundle add anthropic` and `bundle add aws-sdk-core`. After `require "anthropic"`, the client is created with `aws_region`, and `client.messages.create` takes the model ID, `max_tokens` and the messages. A smoke test against Claude Opus 5.5:

```ruby
require "anthropic"

client = Anthropic::BedrockMantleClient.new(aws_region: "us-east-1")

message = client.messages.create(
  model: "anthropic.claude-opus-5-5",
  max_tokens: 1024,
  messages: [{role: "user", content: "Hello, Claude"}]
)

text_block = message.content.grep(Anthropic::Models::TextBlock).first
puts text_block.text if text_block
```